**Starting a TypeScript MCP server on stdio**

Once the tools are written, a Model Context Protocol (MCP) server still has to be made reachable over stdio. In TypeScript, the final step is to hand over the function that builds the server (the function itself, not an instance that it has already produced), together with an `onerror` callback for reporting errors. The SDK call that accepts them is `serveStdio`. In this snippet from the weather example, `buildServer` is the factory that returns an `McpServer` with both weather tools registered:

```typescript
// One factory serves both protocol eras.
serveStdio(buildServer, {
  onerror: (error) => {
    console.error("Weather MCP Server error:", error);
  },
});
```